**Q: My Rust setup script for EFS storage gets refused by the Admin API, but printing the error shows no error code. A coworker's Python version shows it fine. What am I missing?**

The Rust SDK behaves differently here. Enterprise Frontier Safeguards (EFS, in beta) registers your bucket through External Storage requests on the Admin API, where an External Storage is Anthropic's record of your bucket. When the API refuses one of those requests, the Python, TypeScript, C#, Go, Java, PHP and Ruby SDKs fail with an error whose text holds the entire response body, and you look in that text for `error.details.error_code`.

In Rust, the error's text leaves the body out. Call `error_code()` on the API error to read the code.